Running a first Claude API program written in TypeScript takes a single command once the folder is prepared. Preparation means initializing an npm package with `-y`, setting the package's `type` field to `module`, and installing Anthropic's SDK for TypeScript, published as `@anthropic-ai/sdk`. The quickstart's file, `quickstart.ts`, is then executed through `npx` and `tsx`.

```bash
npm init -y
npm pkg set type=module
npm install @anthropic-ai/sdk
# write quickstart.ts, then:
npx tsx quickstart.ts
```